**Sorting "Claude is broken" tickets**

Devon staffs an internal help desk and has three tickets about Claude in Slack. In one, Claude said it couldn't reach the team's issue tracker. In another, it couldn't find a repository. In the third, nothing came back at all. He wants to know whether these share a cause.

Claude Tag treats the first two as access and connection errors. These usually mean Claude did respond but couldn't reach something: a connected service, a repository, or a capability that the sender's seat doesn't include. Devon's next question for those tickets is what the channel or the sender has access to.

The third ticket looks different. One explanation to check is a channel still set to **Legacy (disabled)**, which gets a notice or no reply rather than an access error. Asking each reporter whether Claude answered, and what it said, separates the two groups.